Some 74% of documents are extracted without anyone touching them, out of a monthly volume of more than 132,345, while exceptions, discrepancies and complex terms go to specialists for review. Anthropic's case study reports these figures for the document engine that the private markets fund administrator Alter Domus built with Claude.